**Our contract has been sitting with legal and I'm tired of being the one who nags. Can Claude follow up for me?**

It can. Claude Tag, working in your project's Slack channel, can chase an approval until it closes. That covers a contract sitting with legal, a design review that has no comments, or a pull request waiting on a reviewer. Claude does two things along the way: it nudges when the review stalls, and it posts when the state changes. In your prompt, define what "done" includes, such as approved and not just commented on. If the item is a code approval, the channel needs the code connection, such as GitHub.